**Statsig plugin on the Claude marketplace**

The Statsig plugin is a connector listed on the Claude marketplace at claude.com/marketplace/plugins/statsig. It links Claude to a user's Statsig project. The listing sums up its job in one line: "Explore experiments, inspect feature flags, and manage Statsig project configuration from Claude." A user adds it with the listing's "Add to Claude" button, and the connector then works through the Statsig project access that the user authorizes.